Serena is a plugin listed in the Claude plugin marketplace on claude.com. Its listing describes it as a semantic code analysis MCP (Model Context Protocol) server. Three capabilities are named in that description: intelligent code understanding, refactoring suggestions and codebase navigation. Serena provides all three through integration with the Language Server Protocol, and it hands Claude tools for retrieving and editing code.